Bioinformatician Elif spends her day in Claude Code writing analysis pipelines. Whenever she needs to check how strongly a gene is tied to a disease, she leaves her session and searches in a browser. She wants that lookup available where she codes.

Claude Code users get it by installing the Open Targets integration, which gives access to the Open Targets Platform and its scored target-disease associations. Elif first adds the life sciences plugin marketplace, then installs the plugin from it:

```
/plugin marketplace add anthropics/life-sciences
/plugin install open-targets@life-sciences
```

Next she restarts Claude Code. Finally she verifies that the server is connected by running:

```
/mcp
```

The order is marketplace first, install second, then the restart and the check. Technical details of the integration are in Open Targets' MCP Server Documentation.